**Which settings on a Kubernetes-hosted Claude Enterprise MCP tunnel deserve an extra review before I apply them?**

Look hardest at the egress policy and anything else among the `networkPolicy` values. A change to one of those applies to the pods that are already running, and it does so immediately.

The consequence is that the rollout checks come too late to protect you. If an egress rule is wrong, the running pods lose their connections before `kubectl -n mcp-tunnel rollout status deployment/mcp-tunnel` or any other rollout check has a chance to tell you something. Check an edit of this kind first, and apply it only once you are satisfied that the rule is right.